Carlos, a site reliability engineer, stepped away from Claude Code for a long meeting. He typed nothing the whole time, yet his usage was higher when he returned. Earlier that day he had started a repeating task and let Claude hand off some searches.

An untouched keyboard doesn't mean an idle session. Background work in Claude Code keeps sending requests while nobody is typing. Three kinds are worth watching: a `/loop`, a goal's check after every turn, and Claude's own subagents, the helpers it delegates to, which run in the background by default.

To keep costs down, Carlos should keep an eye on which of these are active before he leaves his desk. Running `/usage` is the first place to look afterward; on Pro, Max, Ultra, Team, and Enterprise plans its breakdown includes subagents.